**Q: Someone on my team called Enterprise Frontier Safeguards a finished, generally available product. Is that accurate, and what agreement covers it?**

Your teammate is mistaken about the status: Enterprise Frontier Safeguards is in beta. The Safety Cases API, which lets your tools find, read, and respond to Safety Cases from Anthropic, is in beta as well.

Enterprise Frontier Safeguards is available under your agreement with Anthropic. Examples of the terms that such an agreement involves are:

- the Internal use only terms
- the Commercial Terms of Service, at https://www.anthropic.com/legal/commercial-terms
- the Service Specific Terms, at https://www.anthropic.com/legal/service-specific-terms

These three are examples rather than a complete list, so look at your own organization's agreement with Anthropic to see which terms it contains.